**Code review: upgrading a Skills helper to Anthropic C# SDK 12.44.0**

A pull request raises the Anthropic C# SDK to version 12.44.0 (2026-08-27) and leaves this helper, written for the earlier beta Skills service, untouched:

```csharp
void Describe(SkillRetrieveResponse skill)
{
    Console.WriteLine(skill.DisplayTitle);
    Console.WriteLine(skill.LatestVersion);
}
```

*Renamed members.* The release changed both properties along with the type, so the helper should read:

```csharp
void Describe(Anthropic.Models.Beta.Skills.BetaSkill skill)
{
    Console.WriteLine(skill.DisplayName);
    Console.WriteLine(skill.LatestVersionID);
}
```

`SkillCreateParams` took the same `DisplayTitle` to `DisplayName` rename. Anything that identified a skill version by its Unix-timestamp `Version` must switch to the `skver_…` `ID` on `BetaSkillVersion`, since that timestamp property was removed.

*The qualified type name.* It is worth keeping. Until this release, `BetaSkill` in `Anthropic.Models.Beta.Messages` named a different thing, the container skill reference holding `SkillID`, `Type` and `Version`. That type became `BetaContainerSkill`, while `BetaSkillParams` on the request side stayed as it was.

*Deletion.* Callers of `client.Beta.Skills.Delete()` deserve a separate look. The method used to refuse while the Skill had any version, and 12.44.0 made it remove the Skill together with all of its versions. Code that counted on the refusal as a safeguard has lost it. The return type also went from `SkillDeleteResponse` to `BetaDeletedSkill`.

*Raw HTTP callers.* `client.Beta.Skills` and `client.Beta.Files` stopped sending `skills-2025-10-02` and `files-api-2025-04-14`, and took on the shapes of `client.Skills` and `client.Files` with `Beta`-prefixed type names under `Anthropic.Models.Beta`. A script that still sends those headers over raw HTTP continues to get the beta shapes, so it will see different shapes from the SDK code.